"Which side of the conversation does a failure belong to?" A developer building a release helper for a mobile banking app's test builds has Claude request shell commands, and one build has just overrun its time allowance. Her first draft appends the bad news as if Claude had written it.

With the Claude API's bash tool (`bash_20250124`), the application runs the command, so the application reports the outcome. An error result travels in a `user` message, inside a `tool_result` block whose `tool_use_id` matches the `id` of the `tool_use` block in which Claude requested the command:

```json
{
  "role": "user",
  "content": [
    {
      "type": "tool_result",
      "tool_use_id": "toolu_01A09q90qw90lq917835lq9",
      "content": "Error: command did not finish within 30 seconds",
      "is_error": true
    }
  ]
}
```

The `content` text says what occurred, and `"is_error": true` marks the tool call as failed. This message continues the same conversation in the next request.